JAKALA's production agents, built on the Claude Agent SDK, divided their work among three Claude models at the time of Anthropic's case study on the company. Claude Opus 4.6 handled the most demanding analytical work. Claude Sonnet 4.6 was the default for agentic workflows. Claude Haiku 4.5 took the steps that were high in volume and sensitive to latency.